An annual Claude Team plan that replaces a monthly subscription starts immediately after the switch is confirmed. The Owner or Primary Owner making the change clicks "Confirm subscription" on the confirmation screen, and the annual plan takes effect then rather than at the end of the current monthly period. Unused time on the previous monthly plan is credited.